**Q: Back from a few days away. Can the RingCentral plugin for Claude catch me up on phone activity?**

It can, through a skill called communications-brief. This skill produces a RingEX Phone communications brief, and it builds that brief from several kinds of data: recent calls, SMS, voicemail, contacts, presence and message-store data.

You choose the time window that the brief covers. The plugin's listing in the Claude marketplace gives options such as the last 24 hours, the last 3 days or the last week. After a short absence, for example, you could ask for a brief on the last 3 days, and after a longer one you could pick the last week.